`/customer-escalation` is the command that invokes the customer-escalation skill in Anthropic's customer-support plugin. It takes a description of the issue, followed optionally by a customer name or account:

```
/customer-escalation <issue description> [customer name or account]
```

One of the skill's usage examples describes a single sign-on (SSO) problem across a whole customer segment instead of naming one account:

```
/customer-escalation SSO login loop affecting all Enterprise customers
```